**Preventing overlapping notes across agent sessions**

Half-overlapping notes can pile up when an agent writes to persistent storage over many sessions. Developers who see this clutter can answer it with an added instruction that covers three points: keep the memory folder's content up-to-date, coherent and organized; rename or delete files that have stopped being relevant; and avoid creating new files unless necessary. The folder in question is `/memories`, the directory used by the memory tool in the Claude API, whose tool type is `memory_20250818`.